**Q: I'm sketching the architecture for a Claude app that uses MCP. I assumed my backend is the "MCP server" and that it pairs with exactly one client. Is that right?**

The roles run the other way. In the basic Model Context Protocol (MCP) architecture, your server is the MCP Client. It connects out to MCP Servers, and those MCP Servers are what contain the tools, prompts and resources. The relationship isn't limited to one pairing either: a single MCP Client can connect to more than one MCP Server. Your backend could, for instance, connect to two MCP Servers, each holding its own tools, prompts and resources and each calling an outside service.